**Q: I've built plenty of CSV imports, and I figured that for a TRES bulk transaction file I could lowercase the headers or shuffle the columns as long as they're all there. Is that fine?**

No on both counts. The `tres-upload-tx-header-validation` skill in the TRES Finance plugin for Claude Code says to use the 17 header names verbatim, with exact spelling, spacing and title case, because they are display names rather than field keys. It also says to keep the prescribed order, columns A to Q:

```
Year,Month,Day,Time,Organizational Wallet,Participating Wallet,Network,Direction,Financial Action,Asset Identifier,Amount,Fiat Value,Fiat Currency,Transaction Hash,Transfer ID,Function Name,Method ID
```

In that layout `Year` sits in column A and `Method ID` in column Q.